Shell commands run in Manual mode in the Claude tab of Claude Desktop on 3P go unchecked when server-side checking is switched off. A built-in check still reviews the other risky actions, but only until Anthropic ends that check. Afterward, the apps disregard the off state for those actions, leaving shell commands outside Auto mode as the only thing that off affects. The gateway key that controls this is `inferenceGatewayAutoModeServerChecks`, which is deprecated for Auto mode.